A student named Olu has typed out the whole Ruby weather server from the Model Context Protocol (MCP) tutorial and saved it as `weather.rb`. He now has a terminal open in the project folder and doesn't know what to type, or what to expect afterwards.

The command that starts this server is:

```bash
bundle exec ruby weather.rb
```

Once it is running, the server listens for messages from MCP hosts, which are the applications that connect to it, such as Claude for Desktop. To try its two tools, `get_alerts` and `get_forecast`, Olu can connect it to such a host. Claude for Desktop uses this same command: the server's entry in `claude_desktop_config.json` sets `command` to `bundle` and `args` to `["exec", "ruby", "weather.rb"]`, and the app launches it in the project directory.